**Customer-managed key activation time**

A customer-managed key, one that you create in your own key management service and register with Anthropic, doesn't always apply the moment you save. For an Enterprise Frontier Safeguards workspace (beta, Claude Platform) that already serves traffic, the key can take up to a day after saving to take effect. The attachment made under **Encryption key** in the Claude Console is permanent.